The ELA student materials of the `k12-lesson-differentiation` skill are three documents: `worksheet_group_a`, `worksheet_group_b` and `worksheet_group_c`. None of them contains teacher notes, look-fors or rationale. All three include a vocabulary glossary, sentence frames, the "If you finish early" anchor task and an open-ended reflective prompt, following rubric O5, which calls for UDL (Universal Design for Learning) across all tiers. These elements are pulled from `shared`, so they are identical across tiers by construction.